Nadia builds software for a museum's remote tours. Her WPF window should listen for camera preview pictures, but the events from the lower layer carry the wrong image type, and she doesn't want conversion code scattered through the window.

The Zoom plugin's UI Integration Guide for Zoom Video SDK Windows handles this in the C# interop layer, `ZoomSDKInterop`, which sits between the window and the C++/CLI wrapper around the native SDK:

```csharp
_sdkManager.PreviewVideoReceived += (sender, e) => {
    var wpfFrame = ConvertBitmapToBitmapSource(e.Frame);
    PreviewVideoReceived?.Invoke(this, new VideoFrameEventArgs(wpfFrame, "self"));
};
```

The interop layer subscribes to the wrapper's `_sdkManager.PreviewVideoReceived` event. It passes `e.Frame`, a Bitmap, to `ConvertBitmapToBitmapSource`, which returns WPF's `BitmapSource` type. Then it raises its own `PreviewVideoReceived` event with a new `VideoFrameEventArgs` holding the converted frame and the user ID `"self"`. Nadia's window subscribes to that second event.